**The deprecated `enforcement_action` field**

`enforcement_action`, in the singular, is a deprecated field on compliance review cases returned by the Claude API's beta List Review Cases endpoint (`GET /v1/compliance/review/cases`). It contains the case's refusal, or null when no refusal applied, and it never holds any other type. Its replacement is the plural `enforcement_actions` array, which reports warnings and bans as well as refusals.

```json
"enforcement_action": { "type": "refusal" }
```